`ant profile activate default` returns your terminal to the `default` profile after an organization admin session. You need it because the admin sign-in changes which profile is active:

```
ant auth login --profile admin --scope org:admin
```

After that login, `admin` is the active profile, so a default block of the Anthropic Terraform provider uses it on the Claude API. An organization admin signs in this way to apply, for example, a configuration that creates a workspace, a service account, a federation issuer and a federation rule.